**Q: Our complaint has a count I can't find in the claim-chart templates. I assume the library just doesn't cover everything?**

That's right. The element template library in the claim-chart skill of Anthropic's claude-for-legal repository (the file `element-templates.md` in the Litigation Counsel plugin) describes itself as not exhaustive. It covers the recurring counts, such as breach of contract, negligence and fraud. When a pleaded count has no template in the library, the instruction is to map directly from the jury instruction, the statute, or the allegations in the complaint. Even for counts that do have a template, the list is a baseline, and the jurisdiction's pattern instruction or governing statute controls.